A blank line came back when a developer at a wedding-planning app echoed the server's name during a restore of self-hosted Claude Managed Agents on Kubernetes. The lookup selects the server's Deployment by label:

```bash
server=$(kubectl -n cma-server get deployment -l anthropic.com/role=server -o jsonpath='{.items[*].metadata.name}')
echo "$server"
```

Empty output is the cue to check that `kubectl` points to the right cluster. Once `$server` holds a name, and after the dispatcher (which manages sandboxes) and the sandbox pods have been stopped, the developer stops the servers:

```bash
kubectl -n cma-server scale deployment/$server --replicas=0
kubectl -n cma-server wait --for=delete pod -l anthropic.com/role=server --timeout=90s
```

The scale command sets the replica count to zero, and the wait allows up to 90 seconds for the server pods to be deleted. The databases are renamed only after this, because swapping while components run can cost sessions created since the backup their files.